**If Anthropic deletes our Claude Tag data, do Claude's Slack posts vanish too?**

They don't. Claude Tag, which is Claude working in your Slack workspace, leaves two separate copies of its work. Anthropic holds a record on its own side. The messages, canvases, files, bookmarks, and pins inside Slack are a different copy, and they follow your workspace's own retention settings.

Deleting the Claude-side record leaves that Slack content in place, because Anthropic doesn't remove it. After you uninstall the Claude app from the workspace, Anthropic has no ability to remove it either. If you want those messages, canvases, files, bookmarks, or pins gone, delete them in Slack.